A science newsletter team runs a Python assistant that searches the web and summarizes findings. Their own function strips old reasoning and stale search output from the history, and they want to delete it.

Context editing on the Claude API (beta) does this clearing server-side while the application keeps its full history. This request combines both strategies, with thinking block clearing listed first as required:

```python
client = anthropic.Anthropic()

response = client.beta.messages.create(
    model="claude-opus-5-6",
    max_tokens=16000,
    messages=[{"role": "user", "content": "Summarize recent quantum error correction results."}],
    tools=[{"type": "web_search_20250305", "name": "web_search", "max_uses": 5}],
    betas=["context-management-2025-06-27"],
    context_management={
        "edits": [
            {
                "type": "clear_thinking_20251015",
                "keep": {"type": "thinking_turns", "value": 2},
            },
            {
                "type": "clear_tool_uses_20250919",
                "trigger": {"type": "input_tokens", "value": 50000},
                "keep": {"type": "tool_uses", "value": 5},
            },
        ]
    },
)
```

The first edit retains thinking blocks for the last 2 assistant turns, counting the turn in progress. The second begins clearing tool results once the prompt passes 50,000 input tokens and keeps the 5 most recent tool use/result pairs.